Looking for the Python methods that create an agent, send it an event or stream its session? Each path begins with `client.beta`: `client.beta.agents.create`, `client.beta.sessions.events.send` and `client.beta.sessions.events.stream`. The product behind them, Claude Managed Agents, has not left beta, and the header that identifies this beta is `managed-agents-2026-04-01`. Async tools, which let a custom tool run in the background while the client keeps messaging the agent, are part of that same beta product.

```python
from anthropic import Anthropic

client = Anthropic()

client.beta.sessions.events.send(
    "sesn_...",
    events=[{"type": "user.message", "content": [{"type": "text", "text": "Deploy main to staging."}]}],
)
```